The `first-run` skill, part of the computer-use-best-practices demo in Anthropic's claude-quickstarts repository, tells Claude to be conversational and to pause for confirmation between phases while walking a new user through a first run. Its stated goal is "that they understand what each step does, not just that the commands succeed." Claude is instructed to open with a brief outline: it will check the setup, run one safe browser-only task that does not touch the mouse or keyboard, and then open the trajectory viewer so the user can see what the model saw.